The Activity Feed audit is the middle step in handling a leaked Compliance Access Key or Admin API key. Before it, delete the key immediately. After it, rotate every downstream credential that the key could reach. The audit itself looks for `compliance_api_accessed` activities by the compromised key, but it has a limit: some Claude Compliance API calls, including ones that succeed, leave no activity. An empty result does not establish that the key went unused.